**What the `relay authenticated` check can't show**

The `relay authenticated` log check shows that Anthropic accepted a Claude Enterprise MCP tunnel's connect token, but it doesn't prove that the forward proxy is in use. A tunnel client without the proxy's address connects directly and passes anyway, then loses its connection when the direct route closes. Before removing that route from the Helm egress policy, run `doctor` on each pod, replacing `<pod>` with its name and `mcp-tunnel` with your install name if it differs:

```bash
kubectl -n mcp-tunnel exec <pod> -c tunnel-client -- \
  /tunnel-client doctor --config /etc/tunnel-client/config/tunnel-client-config.yaml
```